Controlling how much an agent produces over a long chain of tool calls takes something other than a per-request cap. When Claude thinks between calls (interleaved thinking), the work is spread over many Messages API requests, and each request has its own `max_tokens` limit. Ten requests mean ten separate limits, with none covering the total. The tool that addresses the whole turn is a task budget, which gives Claude a target for that turn.